Memory store `access` numbers, idle event streams, and fast mode all changed without raising errors in self-hosted Claude Managed Agents releases after 0.16.0. A number sent for `access` grants the opposite permission. A stream that carries no event for 10 minutes closes, although the turn might still be running. Existing agents that use fast mode with Claude Opus 4.8, or with any model on Amazon Bedrock, Microsoft Foundry, or a `bedrock-invoke` model gateway, run at standard speed if they miss the fast mode requirements.